Two organizations hold 2026 copyright in the Claude for Teachers skill that adapts existing lessons into below, at and above grade-level tiers: Learning Commons and Anthropic, PBC. The license is Apache-2.0, declared as `SPDX-License-Identifier: Apache-2.0`, with complete terms kept in files named LICENSE and NOTICE. These terms apply to `k12-lesson-differentiation`, whose SKILL.md file sits in Anthropic's anthropics/k12-teacher-skills repository on GitHub.